**Q: We already have a Claude Managed Agents agent that wasn't created through Terraform. Can I bring it under Terraform management instead of making a new one?**

You can. The Anthropic Terraform provider supports import for the `anthropic_beta_agent` resource, which represents a Managed Agents agent, and it identifies the existing agent by its agent ID. With the `terraform import` command, that looks like this:

```shell
terraform import anthropic_beta_agent.example_beta_agent '<agent_id>'
```

The first argument is the resource address, made of the resource type `anthropic_beta_agent` and the resource's name in your configuration, `example_beta_agent` in this case. Replace `<agent_id>` with the ID of the agent you want to import.